The Meeting Action APIs are a category of five methods in the Zoom Apps SDK (`@zoom/appssdk`): `shareApp()`, `sendAppInvitation(options)`, `sendAppInvitationToAllParticipants()`, `sendAppInvitationToMeetingOwner()` and `showAppInvitationDialog()`. Of these, only `sendAppInvitation` is shown with options, namely a `participantUUIDs` array and an `action` of `'open'`. The other four are called with empty parentheses.

```javascript
await zoomSdk.shareApp();
await zoomSdk.sendAppInvitation({ participantUUIDs: ['uuid1'], action: 'open' });
await zoomSdk.sendAppInvitationToAllParticipants();
await zoomSdk.sendAppInvitationToMeetingOwner();
await zoomSdk.showAppInvitationDialog();
```